# Code review: upgrading a Claude news assistant's web search tool

**The change.** A news assistant built with the Python SDK on the Claude API calls the Messages API with `claude-opus-5-6`. The pull request changes its tool list.

```python
# before
tools=[{"type": "web_search_20250305", "name": "web_search", "max_uses": 5}]

# after
tools=[{"type": "web_search_20260318", "name": "web_search"}]
```

**Comment 1: the upgrade fits the workload.** This assistant depends on web search for live content past the model's knowledge cutoff, with citations in the response. Its users ask about recent events and announcements, which lead Claude to search. The old version, `web_search_20250305`, is basic search and loads every result into the context window, relevant or not. Dynamic filtering arrived in `web_search_20260209`: Claude writes code that keeps only the relevant parts, cutting token use on search-heavy requests. The chosen `web_search_20260318` includes that and adds response inclusion control for agentic workflows.

**Comment 2: the short definition is valid.** A `type` and a `name` are all that dynamic filtering needs in the request.

**Comment 3: the search cap was dropped.** The author removed `max_uses` and added a system prompt line asking Claude to search sparingly. A system prompt can make Claude more or less inclined to search, but only `max_uses` enforces a limit on searches in a turn. Please restore it on the tool:

```python
tools=[{"type": "web_search_20260318", "name": "web_search", "max_uses": 5}]
```